**Q: We've configured custom data retention on Claude Enterprise. Does it keep applying to people after we remove them, or does their data fall outside the policy?**

It keeps applying, with one exception. In a Claude Enterprise organization, the data of a removed user remains subject to whatever custom data retention settings you have configured. The exception is memory: custom data retention doesn't cover the memory of members who have left your organization.

Retention settings can also affect what the Primary Owner gets when exporting a removed member's project data and chats. Removal alone doesn't delete the person's account or data. For permanent deletion, an Owner or the Primary Owner has to ask Anthropic Support.